# Design note: network needs of a polyglot monorepo in Claude Code cloud sessions

**Goal.** Confirm that our monorepo's download hosts are covered by the default allowed domains of a Claude Code cloud environment. That list applies under **Limited** network access with **Allow package managers** checked, and organizations with the unified HIPAA configuration applied use that configuration's rules instead.

| Component | Allowed hosts it uses |
| - | - |
| Web front end | registry.npmjs.org, registry.yarnpkg.com, jsr.io, nodejs.org, fonts.googleapis.com |
| Data jobs | pypi.org, files.pythonhosted.org, repo.anaconda.com |
| Go services | proxy.golang.org, sum.golang.org |
| JVM services | repo1.maven.org, maven.google.com, services.gradle.org, plugins.gradle.org |
| Rust and Ruby tools | crates.io, rustup.rs, rubygems.org |
| .NET and PHP apps | nuget.org, packagist.org, packages.microsoft.com |
| System packages | `*.ubuntu.com`, launchpad.net |
| Infrastructure tooling | dl.k8s.io, releases.hashicorp.com |
| AWS | `*.amazonaws.com`, `*.api.aws` |
| Google Cloud | cloud.google.com, `*.googleapis.com` |
| Telemetry | `*.datadoghq.com`, `*.datadoghq.eu` |

**Known risk.** Allowed Go hosts don't guarantee a download: `go get` can still fail for a module.

**Available but unused today.** The default list also covers these, should a team need them:

- Ecosystems: pub.dev (Dart/Flutter), hex.pm (Elixir/Erlang), cpan.org and metacpan.org (Perl), cocoapods.org (iOS/macOS), hackage.haskell.org, swift.org and `*.nixos.org`.
- Clouds: azure.com, dev.azure.com, `*.microsoftonline.com`, oracle.com, java.com and `*.r2.cloudflarestorage.com`.
- Tools and mirrors: the Apache and Eclipse hosts, sourceforge.net and packagecloud.io.
- Monitoring: api.honeycomb.io.

**Decision.** Keep **Limited** access with the checkbox checked, since every host in the table is already on the default list.